**Failing early on missing AWS credentials in a C# Claude call**

Stopping before any request is sent when AWS credentials are absent takes one `?? throw` expression in C#. The code below awaits the credentials helper, throws `InvalidOperationException` on a null result, and otherwise sends a US regional request to Claude Opus 4.6 on Amazon Bedrock's `bedrock-runtime` endpoint. This model can answer API version `2026-10-21`, the latest SDK's default, with a 400 error, so the installed SDK version needs pinning. The client type receiving the credentials is `AnthropicBedrockClient`.

```csharp
using Anthropic.Bedrock;
using Anthropic.Models.Messages;

AnthropicBedrockClient client = new(
    await AnthropicBedrockCredentialsHelper.FromEnv()
    ?? throw new InvalidOperationException("AWS credentials not configured.")
);

// US regional endpoint (CRIS)
var response = await client.Messages.Create(new MessageCreateParams
{
    Model = "us.anthropic.claude-opus-4-6-v1",
    MaxTokens = 256,
    Messages = [new() { Role = Role.User, Content = "Hello, world" }],
});
```